An agency builds a website-copy editing assistant for several clients. One buys its cloud services from Amazon, another from Google and a third from Microsoft. The lead developer needs to know whether Claude's ability to open and change files is available to all three.

The feature in question is the text editor tool, which lets Claude view and modify text files through commands that the agency's application executes. Its status is stable on the Claude API, Amazon Bedrock, Amazon Bedrock (bedrock-runtime), Claude Platform on AWS, Claude Models on Google Cloud in both the Anthropic managed and Google managed forms, and Microsoft Foundry. Each client's cloud is therefore covered at stable status. The agency can plan the assistant around this tool and pair it with a supported model, such as `claude-opus-5-6` or `claude-sonnet-5-6`.